**Our team is debating this, and honestly four layers sounds like a lot for one meeting feature. I figure the Zoom plugin's iOS guide splits things up purely for security. Is there more to it?**

Security is only one of three reasons. The iOS architecture guide in the Meeting SDK skill of the Zoom plugin, a partner-built Claude plugin in Anthropic's knowledge-work-plugins repository, separates an app into app, meeting orchestration, SDK adapter and backend signature/token layers. According to the guide, this split keeps security-critical logic server-side. It also says that the split stabilizes delegate/event ordering, and that it makes upgrade drift easier to isolate. Two of the three stated reasons therefore concern event order and upgrades rather than security.